**A teammate says that giving our Claude Managed Agents agent an additional tool for one debugging run means publishing a new agent version. Is that right?**

Your teammate is describing more work than you need. In Claude Managed Agents (beta), session creation accepts an overrides object as the `agent` parameter, marked with `type: "agent_with_overrides"`. It alters parts of the agent's configuration for that single session, and no new version of the agent is produced. Granting an extra tool for one run is a typical use, and trying a different model is another.

One caution applies to your case: an override replaces the agent's value rather than merging with it. Your `tools` override therefore has to name the agent's existing tools that you still want, along with the debugging tool.